**Mobile app restriction and data saved on the phone**

The Mobile app restriction setting on Team and Enterprise plans affects saved data differently by app version. Newer versions of a blocked Claude Mobile app may hide the organization and later remove its saved copy from the phone, including unsent drafts. Nothing is deleted from the user's account. Older versions are blocked too, but they may show a generic error and don't remove saved data. A phone that's offline keeps its copy.